A hand-rolled sync loop, in Claude Managed Agents, is custom automation that owns an agent and keeps it matched to a definition stored elsewhere. A CI script that calls `agents.update()` with checked-in agent definitions is the typical example. Omitting `version` fits this case: the update applies unconditionally, with no 409 to handle. The cost is that a concurrent update from anyone else can be overwritten silently, with no error on either side. For interactive callers, supplying `version` remains the recommended default.